Omar has retired an old cost dashboard and wants to shut off its access to his Claude for Government organization. As an Owner, he can revoke the dashboard's admin API key, the read-only credential that it used to fetch reports.

He goes to **Settings > Admin API keys** in the organization admin portal. The full key was displayed only when it was created, so he identifies it by the last characters shown in the **Key** column. He clicks **Revoke** in that row, then **Revoke** again in the dialog.

Comparing those last characters carefully is worth a moment, since the revocation applies at once and can't be reversed. The very next request made with that key returns a 401 error. If Omar picks the wrong row, the affected tool needs a newly created key.